An on-call engineer is building a timeline after an incident and needs to know when an agent last changed. He reads its creation time, finds a date from months ago, and nearly concludes that nobody has touched it.

He read the wrong field. Items returned by the `anthropic_beta_bedrock_agents` data source in the Anthropic Terraform provider (public beta) carry three times with separate meanings:

- `created_at` is when version 1 of the agent was created, and it is the same on every version.
- `updated_at` is when the version shown was written.
- `archived_at` is when the agent was archived, and it is null if the agent is not archived.

Because `created_at` always refers to version 1, it cannot reveal a later change. The list of agents shows each agent's current version, so `updated_at` tells him when that current version was written.